Claude Haiku 5.5 costs around 75% less to run than Claude Haiku 4.5, according to Anthropic's announcement of the model in the Claude changelog. Anthropic states the figure as an average and as an approximation ("around 75%"), so it describes typical running cost and is not a fixed discount on every request made to `claude-haiku-5-5`.